**USD 200 for paying 20 days early**

Paying a USD 10,000 vendor bill 20 days ahead of its due date saves USD 200 when the terms are 2/10 net 30, a code for a 2 percent discount within 10 days and full payment within 30. Claude is instructed to put a saving like this in front of the owner as a dollar amount and to leave the code out of the presentation. The example and the instruction both belong to the ap-processor skill of Anthropic's Small Business plugin.